**Q: I've been looking at the MCP Tunnels plugin for Claude, and I assume it only gets the Docker setup started and I finish the rest by hand. Is that right?**

No, it covers the whole quickstart. The MCP Tunnels plugin, whose purpose is to connect Claude to a private MCP server through an Anthropic MCP tunnel, provides this command:

```
/create-docker-mcp-tunnel
```

According to the plugin's listing in the Claude marketplace, the command "drives the Docker Compose quickstart end to end." That quickstart is the Docker Compose setup for an Anthropic MCP tunnel, and the command takes it all the way through, from certificates and proxy config to cloudflared and a verifiable sample server.